`oauth-2025-04-20` is a value of the `anthropic-beta` header on Claude API requests. The Python and TypeScript SDKs attach it whenever they authenticate with an OAuth or federation token. Raw HTTP can go without it: Anthropic's curl example for `/v1/messages` sends an OAuth token and no OAuth beta header. Should a raw call come back with 401, adding the header is worth a try.

```sh
-H "anthropic-beta: oauth-2025-04-20"
```